**Several of our teams have started turning on Claude's faster output setting, and finance keeps asking me what it adds up to. Is there something better than logging every response?**

Use the Usage and Cost Analytics API. It is the way to follow Claude fast mode usage and costs across a whole organization. Fast mode, enabled with `speed: "fast"`, is billed at premium prices, so an organization-wide view answers the question your finance team is asking.

Per-response data serves a narrower purpose. The `usage.speed` field in a Messages API response says whether that single request ran at `"fast"` or `"standard"` speed. For totals across the organization, go to the Usage and Cost Analytics API.